**Stopping plugins that install by running a command**

Some Claude Code plugins declare a `command` source, so installing one executes a command on the user's computer. An administrator can prevent those plugins from installing or updating and make terminal sessions stop loading them, with `headersHelper` commands blocked as well. The control is narrow, and remaining source types are outside its reach. In managed settings it is `disableCommandPluginSources`.